**`onAuthenticationReturn` as a debugging probe**

`onAuthenticationReturn(AuthResult ret)` is the callback through which the Zoom Windows SDK reports an authentication result, and the Zoom plugin's authentication guide uses it to diagnose a callback that never seems to arrive. The guide adds a print statement to the body, as shown below. If "CALLBACK FIRED!" never shows up, the guide's conclusion is that the app is not processing Windows messages.

```cpp
void onAuthenticationReturn(AuthResult ret) override {
    std::cout << "CALLBACK FIRED! Result: " << ret << std::endl;  // Does this print?
}
```